`inferenceModels`, the key that lists the picker's models in Claude Desktop on 3P, has an extra requirement when Auto mode is used on a gateway. Until Auto mode's built-in check ends, the list must contain `claude-sonnet-5`, or else an Opus entry or an older Sonnet entry that is tagged by tier. This list meets the requirement through its first entry:

```json
["claude-sonnet-5", "claude-opus-4-8"]
```